`/legal-clinic:build-guide` is a skill in the legal-clinic plugin, which Anthropic publishes in its claude-for-legal GitHub repository. It helps the supervising attorney of a law school clinic write or revise a guide for one practice area, and that guide configures how the plugin's student-facing skills behave. The command takes an optional practice-area argument, such as "immigration" or "housing".

```
/legal-clinic:build-guide
```